Adaptive thinking takes the place of manual extended thinking on Claude Haiku 5.5. Under adaptive thinking, the model determines when to think and how much thinking to do, and the mode is on by default. The manual approach, which sets `budget_tokens`, returns an error on Claude Haiku 5.5. This is a breaking change from Claude Haiku 4.5: Claude API code that still sends `budget_tokens` must replace it with adaptive thinking.